An agent running in the cloud sometimes has to call a function that lives on the user's laptop. On Claude Managed Agents, as the "Ship Your First Managed Agent" workshop explains it, that call travels over the event stream, and the feature is named custom tools. The workshop covers a second need as well: instructions kept in a folder, loaded by the agent only on demand and published in versions. Such a folder is what it calls a skill.